On Claude Team and Enterprise plans, memory and sensitive topics in memory are two separate organization controls. Memory lets Claude carry context from chats into new conversations, while the sensitive topics option covers subjects such as health, race, religious beliefs and politics. Enabling memory doesn't enable sensitive topics. Even when the organization allows sensitive topics, Claude saves nothing in those categories until each user opts in personally.